**A teammate says every call to remove a Plugin installation setting in the Claude API must include the `ce-plugins-2026-09-01` beta header. Is that true?**

It isn't required. The Remove Plugin Installation Setting endpoint accepts `anthropic-beta: ce-plugins-2026-09-01`, so a request that includes it is fine, but you may leave it out. The condition is that a request without the beta header must send the `anthropic-version` header. This call omits the beta header and supplies the version instead:

```bash
curl https://api.anthropic.com/v1/organizations/plugins/$PLUGIN_ID/installation_settings/$TARGET \
    -X DELETE \
    -H 'anthropic-version: 2026-10-21' \
    -H "Authorization: Bearer $ANTHROPIC_API_KEY"
```

The key must be an Admin API key with the `write:plugins` scope, and the Plugins API is limited to Claude Enterprise organizations.